An analyst is asked what file the team will actually receive if Claude takes on the record of their live transactions. Some colleagues work in spreadsheets all day, while a travelling partner reads only messages on his phone.

The deal-tracker skill, in the investment-banking plugin of Anthropic's anthropics/financial-services repository, specifies an Excel workbook as its output. The workbook has four parts: a pipeline overview showing all deals at one row each, per-deal milestone tracker tabs, an action item master list, and a weekly review summary. A team with six live deals would thus see six rows in the overview.

For the partner, the skill offers a Markdown summary for email or Slack distribution. That summary is optional, whereas the workbook is the standard output.